"How Anthropic's Growth Marketing team cut ad creation time from 30 minutes to 30 seconds with Claude Code" is an article Anthropic published on January 26, 2026 as part of its "How Anthropic uses Claude" series. After profiling growth marketer Austin Lau and listing results from other marketing teams, it argued that an opportunity is developing for teams that adopt tools like Claude Code: they can spend less time on repetitive execution and more time on the things that matter to their job.